Curtis administers Claude Enterprise for a logistics company that has the Compliance API enabled. Browsing its activity feed, he finds an entry for a file that a dispatcher had Claude upload to a connected app. He finds nothing for a file that the same dispatcher had Claude fetch that morning.

The gap matches how file transfers with connectors (beta) are recorded. The feature works in two directions: Claude sends files to a connected app, and Claude saves files from one. On Enterprise plans with the Compliance API enabled, sent files are usually recorded in its activity feed. Saved files may not be recorded.

Curtis can look to the feed for most outgoing files, bearing in mind that "usually" isn't "always." A missing entry for a saved file doesn't show that the save never happened.